# Worked example: replying to a vendor email through Claude's Microsoft 365 connector

Priya has a work account connected to Claude, and her administrators have turned on write actions, which let Claude make changes in Microsoft 365. She wants help answering a vendor and wants to approve each step.

**Preparing.** At claude.ai/customize/connectors/yours she selects **Microsoft 365**, finds **Tool permissions**, and sets the tools that make changes to **Needs approval**. She marks a tool she doesn't want used as **Blocked**, which turns it off. She avoids **Always allow**, since Claude could then use the tool unprompted until she switched it back to **Needs approval**. Her message box has **Permission mode**, so she selects **Manual**.

**Asking.** In the conversation she selects **+** at the lower left of the message box and turns on **Microsoft 365**, which is listed under **Connectors** or **Plugins**. She writes, "Draft a reply to the latest email about the vendor contract." Claude detects the tools it needs.

**Approving.** When Claude asks, Priya reads the request and selects **Allow once**. That covers this one change, and Claude asks again next time.

**Sending.** She now has two options:

- If the reply needs no file, Claude can send it. On her work account the email includes a message header identifying it as agent-initiated. A calendar write, file write, or Teams message would carry no such tag. On a personal account, emails Claude forwards or drafts get the header as well, though calendar invitations and drafts Claude didn't create don't.
- If the contract must go with the reply, she finishes in Outlook. Claude can't attach files to its drafts, send a draft that has attachments, or forward a message that has attachments.